Data kept under the customer's control, security and governance built into the foundation, and established architectural patterns in place of ad-hoc structure: these are three properties claimed for the application designs made by one AI-powered design tool that connects to Claude. All three claims come from the tool's own Claude marketplace listing on claude.com, the listing for Pega Blueprint.